A helper function that returns `[]anthropic.MessageParam` suits a standard Claude Message Batch (Messages API requests run asynchronously) in Go, but it produces the wrong type for a batch that needs a beta feature. Such a batch is built for `client.Beta.Messages.Batches`, where each request's settings sit in `BetaMessageBatchNewParamsRequestParams`. The `Messages` there must be of the beta message type, `BetaMessageParam`.

```go
var standard []anthropic.MessageParam     // for MessageBatchNewParamsRequestParams
var beta []anthropic.BetaMessageParam     // for BetaMessageBatchNewParamsRequestParams
```